Sendbird, the messaging platform through which Lotte Homeshopping deployed Claude, was credited by the company's Oh Ju-young for its default security features. In Anthropic's case study, Oh Ju-young said: "Unlike other AI services, Sendbird comes with built-in features like two-factor authentication and message filtering by default, allowing us to seamlessly implement the service while meeting the high-security standards required by a large enterprise like ours." The comparison with other AI services is Oh Ju-young's own.